**How an in-place summary can break a request**

To shorten a long session, a developer swaps the first ten turns for a one-paragraph recap and resends the conversation to the Claude API. On certain models, all thinking blocks located after that recap are now invalid, and a 400 error is possible. The same damage follows from revising an older message or from regenerating the system prompt or tool list. The models on which these edits carry that consequence are the Claude models with preserved thinking.